**Zocdoc in the Claude Marketplace**

Zocdoc is a service for finding and booking medical care, and it is listed in the Claude marketplace as a plugin. The listing sums up its purpose in one line: "Find in-network doctors, see ratings from real patients, and book instantly." All three activities take place from within Claude.

The interaction begins with the user, who shares what kind of care they are looking for. From there, the user explores doctors who are in-network, meaning that they participate in the patient's insurance plan, and who accept new patients. The user can compare ratings from real patients, see which appointments are open, and book one. Each of these steps happens without leaving the chat.

Three tools make up the plugin:

- `bookAppointment`
- `findCare`
- `searchProviderByName`

Two of the names refer to searching, one for care and one for a provider by name, while the remaining name refers to booking an appointment.

The pool that a user searches is described in Zocdoc's listing with three figures. It counts 250,000+ doctors, and those doctors are spread across 200+ specialties and 20,000 insurance plans. The first two numbers carry a plus sign, so they are stated as minimums, whereas the number of insurance plans is given as 20,000. These coverage figures are claims made in the marketplace listing for the plugin.